**Limits of the Amazon Bedrock check for `/resume`**

The Amazon Bedrock check is how Claude Desktop decides that a Claude Code session saved on a Linux or macOS SSH host ran wholly on Amazon Bedrock and may be offered by `/resume` (Claude Desktop 6.28899.6 or later). It can be trusted only as far as the session file that it reads. It also can't tell one AWS account or region from another, so a session from an account with its own retention rules can continue in another account.